**Which URL do I hit to see how much each Claude chat project gets used across our org?**

Call the Get Chat Project Usage endpoint of the Claude API. It is an HTTP GET request to:

```
https://api.anthropic.com/v1/organizations/analytics/apps/chat/projects
```

The response gives activity metrics for each project in the organization, sorted by project ID, with cursor-based pagination. Two conditions apply before it will work for you. Your organization has to be on a Claude Enterprise plan, and the API key you send must carry the `read:analytics` scope. To choose a particular day, add the `date` query parameter as a UTC date in YYYY-MM-DD format, no earlier than 2026-01-01.